**Where do I hook Claude Cowork up to our CRM and other tools? And who decides what it can touch?**

Go to Customize → Connectors in Claude Cowork. Connectors let Cowork work directly with your systems, which makes it more powerful. You control the permissions and the access. As an example, a renewal risk audit uses a Salesforce connector for the renewal book, ARR, account owner, and logged exec commitments, and a Gong connector for the last QBR and recent call sentiment. Zendesk can be added optionally as a custom connector so that open and recently escalated support tickets count toward the risk score.